Assigning subject headings to new library books is the job of one Claude-powered cataloging tool, and its maintainer has been asked to explain in a few sentences how the planned tuning rounds will go. He has no routine yet, only an eval and some failing cases.

Eval hill-climbing, the loop of running an eval, reading failures, changing code and rerunning, includes a short approach paragraph in the plan approved up front. One example approach gives every round the same shape:

- A fresh analyzer reads the train traces, meaning the full transcripts of the cases set aside for iterating.
- The analyzer proposes one change.
- That change is applied.
- The full eval set is rerun.
- A status table is posted.

The example also caps the work: "Running 8 rounds max." Eight is an illustration, and the number of rounds remains the maintainer's call.